"The amount always comes from the company and is never typed or changed." That claim concerns the figure shown when a user checks an electricity, water, piped gas, mobile postpaid or broadband bill in a Claude chat, and the company meant is the one that issued the bill. It appears on the Claude marketplace listing for MyBills AI, a plugin that fetches Indian household bills.